**I turned on `allowManagedMcpServersOnly` in our Claude Code managed settings and people's MCP servers still load. Is it broken?**

It's behaving as designed. `allowManagedMcpServersOnly` restricts nothing by itself. Its job is to make the managed list the only allowlist that applies, and that list lives in a second key, `allowedMcpServers`. When managed settings leave `allowedMcpServers` unset, every server that passes the denylist loads.

Set the pair together:

```json
{
  "allowManagedMcpServersOnly": true,
  "allowedMcpServers": [
    { "serverUrl": "https://deploy.example.com/*" }
  ]
}
```

With both keys, the platform team has an allowlist for the MCP servers that engineers, projects, and plugins add. Servers built into Claude Code, such as Claude in Chrome, skip the allowlist and are blocked with a `deniedMcpServers` entry.